Video editors describe a scene to a stock-music site, and Claude suggests tracks. Today the site prints Claude's paragraph straight onto the page. The developer would prefer that editors see only real catalog entries, with titles and blurbs the company wrote.

Structured outputs, the Claude API feature in which a reply follows a schema the developer supplies, fit this goal. Have Claude return track IDs, then let the site's code look each ID up and display the catalog's own data instead of free text. This is one of Anthropic's output guardrails for a non-promptable offering, where the product enforces limits on what end customers can send or see.

One caution applies to the schema's design. A field such as "why this track works" that accepts any wording is an open text field, and an open text field in the schema isn't a limit.